**What is Hermoso SEO & AI Search, and where would I use it?**

Hermoso SEO & AI Search is a plugin listed in the Claude marketplace on claude.com. Its stated purpose has two parts: getting a website found in search engines, and getting it named in the answers that AI assistants give. You work with it from within Claude. The listing describes a range of jobs under that purpose, including checking how AI assistants treat a brand, auditing pages, researching keywords, writing content and submitting pages to search services.